Switching a prompt and its examples from XML-formatted outputs to JSON-formatted outputs is one arbitrary request a developer can make of Claude in the Anthropic Console. The same tool supports a feedback loop: once a refined prompt exists, the user describes what works and what still doesn't, and runs the process again until the result is satisfactory. Anthropic described both abilities in October 2024 as part of the prompt improver.